**My Azure key already has a `team=platform` tag. I figure `set-attributes --tags` just appends, so I can pass Anthropic's tag alone when preparing the key for Claude?**

That would drop `team=platform`. When you add the organization tag for a Claude customer-managed encryption key (CMEK), `az keyvault key set-attributes` replaces the tags on the key's current version. Every tag you want to keep must be listed in `--tags` as `name=value`, next to the Anthropic one:

```bash
az keyvault key set-attributes \
  --vault-name <your-vault-name> \
  --name <your-key-name> \
  --ops wrapKey unwrapKey \
  --tags anthropic-org-<ORGANIZATION_UUID>=true team=platform
```

`<ORGANIZATION_UUID>` stands for your Anthropic organization ID in lowercase. The same Azure CLI command also restricts the key to `wrapKey` and `unwrapKey`.